**Sharing an AWS account with a sister team's Anthropic organization**

Question: Another division used our AWS account for its own Anthropic organization, and now my S3 activation hits `already_registered`. I've been told to request a fresh AWS account. Necessary?

Answer: No, you can keep the account. For Amazon S3 External Storage (customer-owned storage in Enterprise Frontier Safeguards, beta), first check that you deployed Anthropic's setup file for this specific bucket, then call the Admin API's activate request again. If the check still fails, choose a new bucket name, give that bucket a key and roles of its own, and register it. That new-bucket route is also the fix when no other organization has used the AWS account. Should the new bucket fail in the same way, tell your Anthropic account team.